**Q: Which tools does the Lacuna Research connector actually expose to Claude? I'd like the exact names.**

There are 13, one named for search and twelve beginning with `get_`. Grouped by name, they are:

- Search: `search_lacuna`
- Papers, resources and hypotheses: `get_paper`, `get_resource`, `get_hypothesis`
- Research directions: `get_direction`, `get_direction_papers`
- Authors: `get_author_context`, `get_author_directions`, `get_author_neighbors`, `get_author_papers`
- Institutions: `get_institution_authors`, `get_institution_context`
- Venues: `get_venue_context`

Lacuna Research is a connector on the Claude marketplace for literature search in machine learning and AI. Its listing says that all 13 tools are read-only and can be used without an account.